Sequential agent workflows, in which tasks run in a fixed order, work well when each step involves genuinely different work, according to Anthropic's article on workflow patterns. One example is generating marketing copy and then translating it into multiple languages. Another is extracting data from documents, validating it against a schema, and loading it into a database. A third is a content moderation pipeline that extracts content, classifies it, applies moderation rules, then routes it appropriately.